Customers of a meal-planning app keep complaining that the in-app helper forgets they dislike mushrooms. Its founder, Diego, wants the helper to learn each person's tastes over time.

In the examples bank of launch-your-agent, Anthropic's Claude Code skill for building on Claude Managed Agents, the matching archetype is "Assistant that remembers your users". It is based on the CMA_remember_user_preferences cookbook, which teaches memory stores across sessions for learning and recalling customer preferences. The archetype is a customer-facing helper whose memory store accumulates each user's preferences from one session to the next, so a dislike mentioned last week can be recalled this week.

Two next directions are listed for Diego's later versions: one memory store plus one vault (for credentials) per end user, and Dreams to consolidate.